**Three outcomes of an advisor tool call**

Output from the advisor tool in the beta Claude Messages API can be readable, encrypted, or replaced by an error. Readable output is the `text` of an `advisor_result`. Encrypted output is the `encrypted_content` of an `advisor_redacted_result`. Those two shapes also carry a `stop_reason`. A failure arrives as `advisor_tool_result_error` and carries an `error_code`. A client therefore cannot count on finding `text`. Each shape is delivered in the `content` field, beside `tool_use_id`, of the block named `advisor_tool_result`.